Marcus, a freelance backend developer, watches his costs and works in Claude Code's auto mode, where a classifier makes permission checks. He also tends to change permission mode mid-task, and he wonders what happens to a check that was already under way.

Claude Code 2.1.221 (August 4, 2026) dealt with both concerns. It reduced prompt-cache costs for auto mode permission checks by reusing the cached conversation prefix across decisions, and it made checks for parallel tool calls cache-efficient.

The release also changed what happens when the mode switches while a check is pending. Claude Code now reliably prompts the user instead of applying the stale result from before the switch. When Marcus changes modes at such a moment and sees a prompt, that is the intended behavior.